A board game publisher's screening service turns away uploads of outdated rulebook drafts so that Claude isn't fed old rules. Before announcing this to designers, the developer wants to know precisely what a refusal achieves.

With file checks on, Inference hooks (Claude Enterprise organizations only) sends the publisher's AI security server a file frame, a signed request describing an upload. The usual verdict applies. `allow` lets the file proceed, and `{"action": "deny"}` refuses that upload: Anthropic doesn't store the file and doesn't pass that copy to Claude.

Two limits belong in the announcement. A deny might not stop text that the app reads from the file itself and sends with the message. Also, unlike on other frames, `deny_reason` might not reach the member, so designers may see no explanation from the service.